**We have a dozen Linux servers that people reach through SSH sessions in Claude Desktop. On just one of them I don't want the worktree creation hook to fire. Can I do that without touching the others?**

Set `disableAllHooks` to `true` in that host's Claude Code managed settings. This turns off the host's `WorktreeCreate` hook, which Claude Desktop 18.57950.1 or later otherwise runs by default for remote sessions started with **Worktree** on.

New managed settings can replace Claude Desktop's policy, including the sandbox, so follow the procedure called "Add a key to Claude Code managed settings". The key is also broad: it stops copied plugins' hooks, hooks that users set up on that host, and the hooks in its managed settings.